Per-member self-serve data export is an organization setting, and changes to it show up in the activity feed of the Claude Compliance API. Calling `GET /v1/compliance/activities` returns `ClaudeOrganizationSettingsUpdated` activities, each with an `updates` array of changed settings. For data export, the earlier state (`previous_value`) and the later state (`current_value`) are true, false or null, and the entry is identified by the type `allow_member_data_export`.